**My auditor-style report counts "passing" controls from OCSF events. Can attestation updates from the Claude Compliance API go in the pass column?**

No. An `org_security_control_attestation_updated` activity, one of the Security posture activities in the Compliance API, records what a person stated about a security control. No check ran to produce it. Anthropic's mapping to OCSF (Open Cybersecurity Schema Framework) 1.6.0 therefore says not to map the activity's `status` to `status_id` or to any pass or fail value. Copy it unchanged into `entity.data.status`, where it stands as the attestation's value:

```json
"entity": { "data": { "status": "completed" } }
```

Your report can show that value as something a person attested, but the mapped event should carry no pass or fail result derived from it.